Farid saves every outgoing request to his database as the chat history for a tea shop's assistant, and he also trims old messages to keep it short. Caching has become unreliable. The commerce-prompt-caching skill in Anthropic's commerce-builder plugin flags both habits. The rolling marker, the cache breakpoint placed on the newest persisted message, must go on the outgoing request only; persisting it into the stored conversation adds one marker per turn and breaks hits. Editing or dropping an earlier message rewrites the messages span and invalidates signed thinking blocks on the models that sign them. In the `anthropics/commerce-agents` reference agents, `build_request_messages(messages, rolling_breakpoint=...)` marks only the outgoing copy, and the loops never edit or drop earlier messages. Farid should store the unmarked history and keep it append-only.